`/workspace/<repo-name>` is where a GitHub repository lands in a Claude Managed Agents (beta) session unless `mount_path` says otherwise. A particular branch is selected with a `checkout` such as `{"type": "branch", "name": "main"}`. Both settings can be skipped, but the repository `url` and an `authorization_token` cannot. They all belong to a `github_repository` entry in the CreateSession `resources` array.

```json
{
  "resources": [{
    "type": "github_repository",
    "url": "https://github.com/owner/repo",
    "authorization_token": "ghp_..."
  }]
}
```